A veterinary clinic manager tried the faster stream of Claude Desktop builds for a while and now wants to return to the default. He assumes that changing the setting will put the regular build back on his computer right away.

It won't. The faster stream is the Latest release channel, and the default is Stable. Anthropic's Claude changelog entry of November 17, 2026 explains that when a user switches from Latest back to Stable, the app keeps its Latest build until a newer Stable release comes out. During that wait, the user gets no Stable updates, including any security fixes.

The manager can still set the release channel to Stable in the desktop app's settings. He should expect to keep running his current Latest build until a newer Stable release arrives.